`skills.create` and `skills.delete` apply to a skill itself on Claude Models on Google Cloud (Anthropic managed), not to its versions, which fall under `skills.update`:

```
skills.create  POST /v1/skills
skills.delete  DELETE /v1/skills/{skill_id}
skills.update  POST /v1/skills/{skill_id}/versions
skills.update  DELETE /v1/skills/{skill_id}/versions/{version}
```

Creating a version and deleting a version therefore both need `skills.update`. These three IAM permissions are held by `roles/claude.admin` and `roles/claude.user`, and not by `roles/claude.viewer`.